Nadia produces a podcast, and releasing an episode means touching several separate apps, with links from one needed in the next. She wonders how to write a single set of instructions that crosses all of them.

Anthropic's "The Complete Guide to Building Skills for Claude" covers this as Pattern 2, multi-MCP coordination, to be used when workflows span multiple services. Each MCP is a connection that lets Claude call one service's tools, and a skill is the SKILL.md instructions that direct the work.

The guide gives four key techniques: clear phase separation, data passing between MCPs, validation before moving to the next phase, and centralized error handling. Applied to Nadia's release, each service's work gets its own phase, the instructions say which output carries forward, a check closes each phase, and failures are dealt with in one place.